**What decides whether the Ruby client retries a failed Claude API call, and how long it waits? Status code only?**

The status code is not always the deciding factor. When a response carries an `x-should-retry` header, whose value is `true` or `false`, the Anthropic Ruby SDK obeys the header in place of the status. A 5xx response, which is normally retried, would not be retried if it arrived with `x-should-retry: false`.

A second header governs the delay. Between attempts, the SDK pauses for the length of time given in `retry-after`, or otherwise applies a short exponential backoff. In short, `x-should-retry` settles whether another attempt happens, and `retry-after` settles how long the pause is.